**Resources tab (MCP Inspector web client)**

The Resources tab of the MCP Inspector web client is shown when the connected Model Context Protocol server has the `resources` capability. It lists the server's resources and resource templates along with their MIME types and descriptions, and selecting an item reads its content. A **Subscribe** control is offered on servers that support subscriptions. The way a subscription works is not the same in both protocol eras, legacy and modern.